**Switching organizations can strand a Terraform-managed Anthropic resource**

A resource can fall out of Terraform's management when a configuration for the Anthropic Terraform provider moves to a different organization. That happens when the resulting plan would create the resource again and you apply it: the original is left outside Terraform. The switch can also end in a halt, where the provider reports `Resource belongs to another organization`. Because that error can appear but isn't guaranteed, a plan that runs without it may still contain a re-creation.